**Stopping an old idle from ending the current turn**

Replaying history in a Claude Managed Agents session brings back idle events from previous turns. A handler that treats idleness as the finish would exit on one of them too soon. The fix is timed before the next `user.message` goes out: collect the IDs of all existing idles and add them to the set of events that the handler ignores. In the Python SDK, this filtered call returns them:

```python
client.beta.sessions.events.list(session.id, types=["session.status_idle"])
```